Columns A to Q of a TRES Finance bulk transaction upload CSV carry 17 header names in a prescribed order, running from `Year` in column A to `Method ID` in column Q. Since these are display names and not field keys, spelling, spacing and title case all have to be copied verbatim. Both requirements, exact wording and fixed order, come from the `tres-upload-tx-header-validation` skill of the TRES Finance plugin for Claude Code.